To start a focused research session on any topic, the research-agent demo in Anthropic's claude-agent-sdk-demos repository on GitHub provides a slash command that takes the topic as its argument. Both the purpose and the expected argument are declared in the YAML frontmatter at the top of the command's Markdown file:

```yaml
---
description: Start a focused research session on any topic
argument-hint: "<topic>"
---
```

This frontmatter belongs to `research-agent/.claude/commands/research.md`, the file that defines the `/research <topic>` command.